**Style guide for authors of eval cases**

These rules apply to anyone contributing cases to an eval of an agent or prompt built on the Claude API.

**Make the verdict reproducible.** Imagine handing one model output to two domain experts who cannot confer. If they might split on pass versus fail, tighten the criteria. "Write a good summary" allows reasonable disagreement, so its score tracks the grader's taste as much as the model's ability.

**Name every deliverable.** If grading depends on an output, a filename or a format, put it in the prompt. Leaving it out makes the case under-specified.

**Leave the decisions to the model.** A prompt that lists each step in order is over-specified. It is a recipe, and the model has nothing left to decide.

**Write plainly.** Difficulty belongs in the problem. A case that looks hard only because of obscure phrasing scores the ability to decipher prompts.

**Choose subjects that require the work.** In a retrieval or tool-use case, a question about a famous company or city may be answered from parametric memory (what the model retained from training) with no lookup at all. Use an obscure subject or invent one, such as a fictional supplier whose details exist only in the test data, so that recall cannot carry the case.

**Keep the answer out of sight.** Before submitting, look for the expected answer or a near-paraphrase in the prompt, the system message, the few-shot examples, the tool descriptions and any file the agent can open. Its presence in any of them is label leakage. Write few-shot examples fresh, since pasting them from the golden set of expected answers is a common way for leakage to enter.